Before launching a tool that grades thousands of student essays, an engineer wants to know how large each upload to Claude may be. On the first-party Claude API, the maximum request size depends on the endpoint:

| Endpoint type | Maximum request size |
| --- | --- |
| Messages API | 128 MB |
| Token Counting API | 128 MB |
| Batch API | 256 MB |
| Files API | 500 MB |

A 300 MB batch submission is therefore over the limit, and the essays need to be divided among requests of at most 256 MB each. An oversized request fails with a 413 `request_too_large` error. On the first-party Claude API, Cloudflare returns that error before the request reaches the API servers. These figures describe the first-party API; for other platforms, the API overview is the place to check.